Preserved thinking, the reuse of Claude's earlier thinking blocks while the history before them is unchanged, ranks below safety and privacy. A secret, or personal data that must be deleted, comes out of every message and summary that holds it, and out of `system` and `tools`. A compaction block containing the text is deleted, and the conversation starts again from a summary the developer writes.